During a code review, Samir notices that a junior colleague copied a Zoom co-browsing URL out of a sample workflow. He wants to tell the colleague which file to trust for the spelling of a path and which to read for how calls fit together.

The rest-api skill of the partner-built Zoom plugin, in Anthropic's knowledge-work-plugins repository, separates those two jobs. Its Cobrowse SDK API reference, `cobrowse-sdk-api.md`, is meant for endpoint discovery and inventory, and its methods and paths are generated from the official Zoom API Hub `paths` object. The skill's `examples/` directory, which the reference points to as `../examples/`, is for orchestration patterns and is not the canonical source of path names. Samir asks his colleague to keep the workflow's structure but verify each path, such as `/cobrowsesdk/past_sessions`, against the reference table.